GitHub Actions is the issuer used in the example for the Claude API's beta Create Federation Issuer endpoint, which registers a trusted OIDC issuer for workload identity federation. The body sent to `POST /v1/organizations/federation_issuers` is:

```json
{
  "issuer_url": "https://token.actions.githubusercontent.com",
  "name": "github-actions"
}
```

Here `issuer_url` is the value that the `iss` claim of incoming JWTs must match exactly. The `name` is a slug of lowercase letters, digits and hyphens that must be unique within the organization; a duplicate returns 409.